Real estate agents upload room-by-room listing photos, and a brokerage's tool asks Claude to draft the listing text. The backend calls the Messages API through Amazon Bedrock, and the engineer plans to pass all the full-size originals as links in one request.

That plan runs into each of the three restrictions Amazon Bedrock places on Messages API image requests:

1. The source must be base64, with the encoded image embedded in the request body. Links and Files API `file_id` references are unavailable.
2. Each image may be at most 5 MB in its base64-encoded form.
3. The total request size allowed is lower.

The tool should therefore download each photo, pre-resize or crop the large ones, encode them, confirm that every encoded image stays within 5 MB, and spread a big listing over several requests. All Claude models support vision on Amazon Bedrock under these conditions.